An IT administrator's company runs on Jira, Microsoft Teams and GitLab. Looking at a template plugin that ships with other services, he asks whether his company's tools are accounted for.

The `CONNECTORS.md` file of the `engineering-workflow` example plugin, from the create-cowork-plugin skill in Anthropic's knowledge-work-plugins repository, lists three placeholders. Each is written as `~~category` and stands for whatever tool the user connects in that category.

| Placeholder | Included server | Other options |
| --- | --- | --- |
| `~~project tracker` | Linear | Asana, Jira, Monday |
| `~~chat` | Slack | Microsoft Teams |
| `~~source control` | GitHub | GitLab, Bitbucket |

Linear, Slack and GitHub are the included servers. His three tools all appear as other options: Jira under the project tracker placeholder along with Asana and Monday, Microsoft Teams as the single alternative for chat, and GitLab under source control along with Bitbucket.